Domain allowlists and blocklists are the optional controls on web search and fetch in Claude Managed Agents, Anthropic's beta harness for autonomous agents. Web search and fetch are the built-in tools with which Claude searches the web and retrieves content from URLs. An allowlist names the domains that the tools may reach, and a blocklist names domains to keep out. A developer can set either kind, or apply no restriction at all.